A member's access to an organization's Team or Enterprise account can be withdrawn by the organization when that becomes necessary. On Claude for Work, the name covering both plans, the person able to do this is the one the organization has designated to manage Work accounts and their data. That role is the Primary Owner, who can remove the member from the Claude for Work plan account.